# Design note: conversation history for a self-managed Claude Fable 5.2 agent

**Scope.** This design applies to code that assembles the Messages API `messages` array itself. Conversations whose history is managed by Claude Code, claude.ai, Claude Managed Agents, or the Claude Agent SDK need none of it.

**Constraint.** Claude Fable 5.2 ties every `thinking` block to the `system` prompt, `tools`, and messages ahead of it. Sending a block back after altering any of those fails the prefix check with a 400 error.

**Decisions.**

1. History is append-only. Earlier turns are never rewritten.
2. `system` and `tools` are fixed when the session begins.
3. Changes to instructions or tools go in mid-conversation system messages, which are `role: "system"` messages added later in the conversation, on platforms that offer them.
4. Context is trimmed with server-side compaction or context editing.

**Mandatory tool calls.** Claude Fable 5.2 rejects forced `tool_choice`, so a required call also uses a mid-conversation system message. It follows the latest `user` turn, names the tool, states that the call is required for this turn, and tells Claude to begin its response with the call. Nothing earlier is modified, which preserves both the prompt cache hits and the thinking blocks of previous turns.

**Mismatch policy.** Production keeps `prefix_mismatch_behavior` at `"error"`, the default, since under these rules a mismatch signals a bug. While such a bug is being repaired, `"drop_block"` together with the `thinking-binding-controls-2026-08-01` beta header discards the affected blocks and proceeds without their reasoning. The setting returns to `"error"` afterward, because losing blocks can increase output tokens.